**Briefing: How the inbox-manager Digest Stays at Ninety Seconds**

**Subject.** The inbox-manager skill belongs to Anthropic's Small Business plugin in the GitHub repository anthropics/knowledge-work-plugins. Its digest format reference treats the email digest as "the product" of the skill, with all other work upstream. The digest should take ninety seconds to read, and the reference blames an overrun on loose triage rather than on a format that is too tight.

**Exclusions.** Claude is told to omit four things:

- Subject lines in bulk, since "A list of 63 subjects is the problem restated."
- Explanations of how the sorting worked, because the owner cares that it is right, not how.
- An itemized list of handled mail.
- Confidence hedging on every item. Uncertainty is stated on the one item it concerns.

**Handled mail.** This group gets a single count with categories and a fixed closing suffix, "filed and archived — nothing needs you; ask to see any category," which tells the owner what "handled" means. The reference's made-up example for Okonkwo Mechanical renders it this way:

```
HANDLED — 48
   26 receipts · 11 newsletters · 7 shipping · 4 platform notices
   Filed and archived — nothing needs you. Ask to see any category.
```

The same example lists each handoff as one short entry. A supplier invoice and a statement go to the ap-processor skill, and a homeowner's web inquiry goes to the speed-to-lead skill.

**Without a connector.** The format does not change apart from the last line, which offers the drafts ready to copy into the owner's mail client, as one file or one at a time. The skill counts this as a complete outcome and not a degraded one, as the owner is still spared the hour of triage and the hour of writing.